The full trace of a Claude Managed Agents session can be read in the Console, and Anthropic's site reliability engineering (SRE) incident response example runs with full observability there. That covers a build started by a webhook, taught by a Skill and equipped with custom tools. The webinar showing it is "Cooking with Claude: Building an SRE Incident Response Agent."